A CEL `condition`, written in Common Expression Language, gives a Claude Workload Identity Federation (WIF) rule for AWS finer control than role ARN and audience alone. It matches on the `https://sts.amazonaws.com/` claim of the token issued by AWS STS `GetWebIdentityToken`. Inside that claim are `aws_account`, `org_id`, `principal_id`, and whatever `request_tags` the caller passed.